**Worked example: "Is fast mode worth it for us?"**

A team runs a report generator on the Claude API and asks `/claude-api latency-optimize` whether fast mode would help. Fast mode is a latency lever that costs extra money. Because the request is a question, the subcommand edits nothing. It answers for this code and describes any diff without writing it in.

The answer opens by saying whether fast mode is likely worth measuring here and why. Suppose the logs show that most of each task passes while long reports are being generated. In the approximate equation task time = calls × time to first token + output tokens ÷ output speed + everything else, that is the middle term, which fast mode acts on. A measurement looks reasonable, and the answer places cost beside the possible gain.

It then names an alternative that adds no cost: producing fewer output tokens. That change acts on the same middle term, so the team has an unpaid option to weigh against the paid one. Adding no cost refers to dollars only, and shorter output still needs a quality check.

Different logs would give a different answer. If most of the wait were tool execution, fast mode would miss it, and the reply would name changes that reach the time outside the model.

Now suppose the team replies, "make it faster, and spend up to fifty dollars measuring." Edits are now permitted, and the timing runs are funded. Fast mode is still not written in. The fifty dollars pays for measurement and says nothing about what each production task may cost. Until the team names a per-task limit that covers it, or says speed at any price, the limit is no extra cost and fast mode remains a priced proposal.